**My plan was to join our LLM gateway logs to the Claude for M365 OpenTelemetry spans on `session.id`. Searching the gateway for those values returns nothing. What am I missing?**

The gateway never receives that value. The Claude for M365 add-in (Excel, PowerPoint, Word, and Outlook) puts `session.id` on the spans it sends to your custom collector, but it does not send it to your model provider, gateway, bootstrap endpoint, or identity provider. None of those services' logs can be joined to spans on it.

The link that can work is the message `id`. Take `request_id` from a completed `agent.stream` span, the span for a model call, and search for that `id` in the gateway logs. The logs must record it and identify each user.